An operations engineer has been told to stand up the firm's automated data-room reviewer by Friday and needs to know which settings must be in place first.

The `diligence-grid` cookbook in anthropics/claude-for-legal is deployed by exporting environment variables and running the deploy script:

```bash
export ANTHROPIC_API_KEY=sk-ant-...
export BOX_MCP_URL=...
export GDRIVE_MCP_URL=...
export IMANAGE_MCP_URL=...          # optional; set the toolset default to enabled if used
export DEFINELY_MCP_URL=...         # optional; for clause-structure QA of the normalizer pass
../../scripts/deploy-managed-agent.sh diligence-grid
```

He exports `ANTHROPIC_API_KEY`, `BOX_MCP_URL` and `GDRIVE_MCP_URL`, the last two being the MCP connector URLs for Box and Google Drive. `IMANAGE_MCP_URL` is optional, and if he uses it he must also set that toolset's default to enabled. `DEFINELY_MCP_URL` is optional as well and serves clause-structure QA of the normalizer pass. The script uploads skills, creates leaf workers and sends `POST /v1/agents` with the resolved config.